Priya, a backend developer, has installed a Python package that offers Git tools to agents. She can start it from her terminal, but she does not know how to tell her own agent program to use it.

In the Claude Agent SDK for Python, a local MCP (Model Context Protocol) server is described in a dictionary. The key is the server's name, and the value holds the `command` to run and its `args`. The dictionary goes to `ClaudeAgentOptions` through the `mcp_servers` parameter:

```python
from claude_agent_sdk import ClaudeAgentOptions

git_mcp = {
    "git": {
        "command": "uv",
        "args": ["run", "python", "-m", "mcp_server_git", "--repository", git_repo_root],
    }
}

options = ClaudeAgentOptions(
    model="claude-opus-5-5",
    mcp_servers=git_mcp,
    allowed_tools=["mcp__git"],
)
```

Here `git_repo_root` must be a valid Git repository path, which `git rev-parse --show-toplevel` returns. In the Claude Cookbook example, `mcp_server_git` is installed with `uv sync` from the project's `pyproject.toml`.